**Q: Half my week is client calls and the other half is organizing whatever came out of them. Do the Zoom or Atlassian integrations in Claude for Small Business do anything about that?**

The partners say they do, in statements included in Anthropic's announcement of new Claude for Small Business workflows and integrations. The statement about Zoom and Bonsai describes a division of labor: Zoom captures what was said on a call, and Bonsai turns it into the work, ready for the owner's OK.

The Atlassian statement covers Jira, Confluence, Loom, and Trello. It says Claude and the Atlassian connector plan the week, track the campaign, and turn tasks that owners repeat into workflows they don't have to rebuild.